Dozens of times a day, a museum's audio-guide team launches an agent to triage changes in one large codebase. Worried about waiting for a full download on each launch, an engineer begins sketching a script that keeps a zipped copy of the code and hands it to every run.

Claude Managed Agents (beta, header `managed-agents-2026-04-01`) already speeds up repeat use. When a GitHub repository is mounted into a session's sandbox as a `github_repository` resource, the repository is cached, and later sessions that use the same repository start faster. The engineer lists the same repository each time, as in this Python SDK call:

```python
session = client.beta.sessions.create(
    agent=agent.id,
    environment_id=environment.id,
    resources=[
        {
            "type": "github_repository",
            "url": "https://github.com/org/repo",
            "authorization_token": "ghp_your_github_token",
        },
    ],
)
```

The gain applies to future sessions on a repository that has been used before.